A staff auditor faces thousands of invoices and needs a way to pick some for testing that nobody can call slanted. The audit-support skill in Anthropic's finance plugin names random selection as the default method for transaction-level controls with large populations. The method has four steps. The tester defines the population, meaning all transactions subject to the control during the period. The tester numbers each item sequentially, then uses a random number generator to select the sample items, and ensures there is no bias, so that all items have equal probability. The skill lists the advantages as statistical validity, defensibility and the absence of selection bias. It also gives two drawbacks: the method may miss high-risk items, and it requires a complete population listing. The auditor needs the full invoice list in hand before starting.